**If I configure headers for our bootstrap server, will Claude Desktop still pop up a login for everyone?**

Normally not. When `bootstrapHeaders` (a JSON object of request headers) or `bootstrapHeadersHelper` (an executable that prints such an object) is set and `bootstrapOidc` is not, Claude Desktop regards the headers as enough authentication. It fetches the configuration from your bootstrap server without asking the user to sign in. A `401` or `403` from your server at launch does bring up a sign-in prompt, though.

Watch the precedence of the `Authorization` header as well. If a user is signed in, that user's bearer token takes the place of any `Authorization` header you configured, so your server receives the bearer instead of your static value.